A beekeeping app wants hobbyists to snap a hive frame and get a description of what is visible on it. Its developer has working text requests to `claude-opus-5-6` and has spent an afternoon hunting for the switch that unlocks pictures.

No such switch exists, because Claude's vision feature (image understanding) needs no activation. It is marked "Always on" for the Messages API, and it has the same "Always on" status for Claude Managed Agents. Every Claude model supports it, so the developer doesn't have to move to a special model either.

The only change is to the request itself: add an `image` content block to the user message. On the Claude API, that block can carry base64-encoded data, a URL, or a `file_id` returned by the Files API. Amazon Bedrock, Amazon Bedrock (bedrock-runtime) and Claude Models on Google Cloud (Google managed) take base64 only.